Sending, browsing, looking up and taking back invitations are the four things the Admin API can do with Claude Enterprise invites. The two that change something call for an Enterprise Admin API key with `write:members`: sending is `POST /v1/organizations/invites`, and taking back is `DELETE /v1/organizations/invites/{invite_id}`. Sending also takes `write:rbac_groups` if the role is `managed` or groups are attached. Reading uses `read:members` (the read-only `read:org_audit` scope works too): `GET /v1/organizations/invites` returns the list, and `GET /v1/organizations/invites/{invite_id}` returns a single invite by its ID.